**Finding last month's spending at a retailer by asking Claude**

How much went to one retailer last month? Which purchases fall in a given category? What items were in a particular order? A shopper can put questions like these to Claude in plain English and have them answered from the shopper's own purchase history. The history comes from retail accounts, such as Walmart, Target and Amazon, linked through Subtotal, and the Claude marketplace plugin that makes it available is Subtotal: For Shoppers.